The owner of a small online furniture shop already works with Claude and wants help understanding why rival shops appear above hers in search results. She also wonders where those rivals get their visitors and which sites link to them. She looks for something she can add to Claude that deals with these questions.

The Claude marketplace lists a plugin named Semrush at claude.com/marketplace/plugins/semrush. Its listing names seven areas: SEO (search engine optimization), keyword research, competitor analysis, traffic and market analytics, backlink analysis, domain analysis and PPC (pay-per-click advertising). Her question about search rankings falls under SEO and competitor analysis, her question about visitors under traffic and market analytics, and her question about links under backlink analysis. To get the plugin, she opens that marketplace page and uses its "Add to Claude" link, which opens in a new tab.